What carries over from a working Claude in Amazon Bedrock (`bedrock-mantle`) setup to the Claude Managed Agents beta on Amazon Bedrock? The SDK packages do, after an upgrade to the latest version through your package manager; a new project installs that version directly. The bearer tokens and the model IDs do not, because they don't work with Claude Managed Agents. The client object changes as well: requests go through a separate client included in those packages, which in Python is `AnthropicBedrock`.